**Q: We route across several Claude models and sometimes want thinking off. How should I read the `disabled` entry in the beta Models API, especially for a model with no thinking at all?**

Thinking type `disabled` means thinking is turned off. According to Anthropic's reference for the beta Models API, the `disabled` entry in `BetaThinkingTypes` is false exactly when a request that sends that type gets a 400 from the model. On a model that does not support thinking, the entry is true.

A true value does not guarantee that your request succeeds. A request sending `disabled` can still be rejected for another reason, such as an effort level the model does not allow with thinking off, so your routing should account for the effort level too.